The document-coverage-audit skill in the Juniper Square plugin for Claude checks whether everyone in a Juniper Square fund received a given document for a tax year or quarter. The documents it covers are the K-1, 1042-S, NAV statement and account statement. It goes investor by investor, and it flags what a quick search misses.